Marisol is about to step into a long meeting. Her branch has a half-finished refactor, an open pull request and a flaky test run, and she wants Claude Code to keep things moving without a detailed brief.

Running `/loop` in Claude Code with no prompt covers this. The `/loop` bundled skill repeats a prompt while the session stays open, and when she supplies none, Claude uses a built-in maintenance prompt. On each iteration it goes in order: first it continues unfinished work from the conversation, then it tends to the current branch's pull request (review comments, failed CI runs, merge conflicts), and when nothing else is pending it runs cleanup passes such as bug hunts or simplification. Every run passes through her session's permission checks before pushing or deleting anything. On Amazon Bedrock, Claude Platform on AWS, Google Cloud's Agent Platform and Microsoft Foundry, this needs v2.1.248 or later.